**Q: Our executives always ask how figures were calculated. A report from Anthropic's people-report skill includes a part explaining that, doesn't it?**

It does. The Markdown output template of the people-report skill (human-resources plugin, Anthropic's knowledge-work-plugins repository) ends with a Methodology section covering how the numbers were calculated and any caveats. The template is headed with the report type and date and has five sections: an Executive Summary of 2-3 key takeaways, a Key Metrics table, a Detailed Analysis with charts, tables, and narrative, Recommendations, and Methodology. The heading and the table look like this:

```markdown
## People Report: [Type] — [Date]

### Key Metrics
| Metric | Value | Trend |
|---|---|---|
| [Metric] | [Value] | [up/down/flat] |
```